Samir freelances for several clients and keeps a style guide outside any one project. His project's instruction file pulls the guide in, but Claude Code leaves it out and never asks permission.

His file is `AGENTS.md`, and the guide comes in through an `@` import that points outside the working directory. Under Claude Code's agents-md mod, such an import is honoured only once the approval the engine asks for a `CLAUDE.md`'s external imports has been given. Without that approval the import is left out, as a `CLAUDE.md`'s would be.

No prompt appeared because the approval dialog is raised for `CLAUDE.md` imports alone. Samir's guide loads only after that approval has been given. The rule holds in both modes that load `AGENTS.md`: `claude-md-or-agents-md` (the default) and `claude-md-and-agents-md`.